# Code review: verifying a new vault credential by reading its secret back

The Python function below inspects the parsed JSON reply from POST `/v1/vaults/{vault_id}/credentials`, the beta Claude API endpoint that adds a credential to a Claude Managed Agents vault.

```python
def verify(cred, sent_token):
    assert cred["auth"]["token"] == sent_token
    return cred["auth"]["mcp_server_url"]
```

**The token comparison can't pass.** The endpoint answers with a `BetaManagedAgentsCredential`, and sensitive fields never appear in responses. For a `static_bearer` credential, `auth` holds `type` and `mcp_server_url` and nothing else. Confirm creation by checking that `type` is `"vault_credential"` and that `id` has the `vcrd_` prefix.

**The function assumes one shape.** `auth` has three variants, distinguished by `auth.type`: `"mcp_oauth"`, `"static_bearer"` and `"environment_variable"`. Only the first two describe an MCP server. The environment variable variant returns `type`, `secret_name`, `networking` and `injection_location`, so looking up `mcp_server_url` fails, and the secret value is withheld too.

**Optional OAuth members need care.** An `mcp_oauth` reply has no access token. Its `expires_at` is missing when the expiry isn't known, and `refresh` is optional as well, so read both with `.get()`.

Suggested rewrite:

```python
def describe(cred):
    assert cred["type"] == "vault_credential"
    assert cred["id"].startswith("vcrd_")
    auth = cred["auth"]
    if auth["type"] == "static_bearer":
        return auth["mcp_server_url"]
    if auth["type"] == "mcp_oauth":
        return auth["mcp_server_url"], auth.get("expires_at"), auth.get("refresh")
    if auth["type"] == "environment_variable":
        return auth["secret_name"], auth["networking"], auth["injection_location"]
```